`cmek_context_unavailable` is an error code that the Claude API's beta Create Skill Version method (`POST /v1/skills/{skill_id}/versions`) can return. It comes with HTTP status 503 and is found in the response body as the value of `error.details.error_code`. The similarly named codes `cmek_key_disabled` and `cmek_key_network_blocked` use status 400 on this endpoint instead.